# Diagnosing missing gateway restrictions in Claude Desktop

An administrator running a Claude apps gateway may notice one of two things on Claude Desktop machines. A Code tab session under a gateway `cli` policy has no egress allowlist, or plugins installed earlier from user-added marketplaces still load after those marketplaces were turned off in Claude Desktop's managed configuration. Both are effects of Claude Code ignoring parent settings, the settings that Desktop passes when it starts Claude Code. Work through these checks in order.

1. **Rule out expected `WebFetch` behavior.** Even with the `parentSettingsBehavior: "merge"` opt-in in place, the egress allowlist permits the listed hosts for `WebFetch` and does not block other hosts. What it limits is shell commands, where the sandbox runs. A `WebFetch` request that reaches an unlisted host is not evidence of a missing opt-in.

2. **Look for a `policyHelper`.** When one supplies the fleet's managed settings, Claude Code doesn't merge parent settings, so the opt-in can't be used there.

3. **Find the selected source.** On a machine that only runs Claude Desktop, call `resolveSettings()` from the Agent SDK. In the returned `sources` list, the `managed` entry has a `policyOrigin` of `plist`, `hklm`, or `file`.

4. **Put the snippet in that source.** The named client-side source is the one that must carry it:

```json
{
  "forceLoginMethod": "gateway",
  "forceLoginGatewayUrl": "https://claude-gateway.internal.example.com",
  "parentSettingsBehavior": "merge"
}
```